After restoring code in Claude Code, you might find that some edits are still in place even though they were made with Claude's own file editing tools. One explanation is who made them: your session's checkpoints (restore points for edited files) usually miss work done by a subagent. The word "usually" matters, since the result depends on the way it ran. A foreground skill with `context: fork` is rewound normally, which is the exception to the limitation on subagent edits.